**A teammate says Claude Platform on AWS matches the Claude API model for model on on-demand compaction. True?**

Almost, with one family missing. On-demand compaction lets your application request a conversation summary with the `compaction` parameter, and it's in beta (`compact-2026-09-04`) on the Messages API of Claude Platform on AWS for these models:

- Opus: Claude Opus 5.6, 5.5, 5, 4.8, 4.7, 4.6
- Sonnet: Claude Sonnet 5.6, 5.5, 5, 4.6
- Haiku: Claude Haiku 5.5
- Fable: Claude Fable 5.2, 5.1, 5

The gap is Claude Mythos. The Claude API supports the feature on Claude Mythos 5.2, 5.1, 5 and Mythos Preview, while Claude Platform on AWS lists none of them.